Technical writer Lucía is drafting an onboarding guide for her company's Zoom diagnostics page. She wants to state how long a connection attempt waits by default, but the two code examples open on her screen give different numbers.

She hasn't misread them. The Probe SDK validation notes in the partner-built Zoom plugin for Claude (repository anthropics/knowledge-work-plugins) list this under contradictions and drift indicators as "Timeout example variance". The Zoom Probe SDK docs and the `zoom/probesdk-web` sample show different `connectTimeout` defaults in their code snippets.

The finding is that the snippets disagree with each other. Lucía therefore can't treat either snippet's `connectTimeout` figure as one that both the docs and the sample agree on, and her guide can mention that the two differ.